Halfway through writing signature-checking code by hand, a developer at a wedding-planning app wonders whether Anthropic's alerts need a custom scheme. An alert about a failing encryption key will pause the app's Claude features, so a forged request must not get through.

No custom code is needed. Organization webhooks, in beta on the Claude API, follow the Standard Webhooks specification, and any Standard Webhooks library can verify a delivery. Each delivery arrives with three headers:

- `webhook-id`
- `webhook-timestamp`
- `webhook-signature`

The library checks the signature against the endpoint's signing secret, a `whsec_`-prefixed string returned only when the endpoint is created or its secret is replaced. Verification comes first: the receiver should trust an event, and pause anything, only after the signature passes. It then has to return a `2xx` status within 5 seconds of the delivery.